**`tool_search_tool_search_result`: the nested results object**

`tool_search_tool_search_result` is the object nested in the `content` of a `tool_search_tool_result` block, which the Claude API returns after Claude 4.5 or a later model uses the tool search tool. Its `tool_references` array lists the discovered tools, and the outer block's `tool_use_id` identifies the search call:

```json
{
  "type": "tool_search_tool_result",
  "tool_use_id": "srvtoolu_01ABC123",
  "content": {
    "type": "tool_search_tool_search_result",
    "tool_references": [{ "type": "tool_reference", "tool_name": "get_weather" }]
  }
}
```

The outer block must be kept in the message history as is.